**How long does a Managed Agents session transcript stick around, and is there any ZDR option?**

A transcript stays until you delete it. Sessions in Claude Managed Agents (beta) are stateful resources, so their transcripts persist, and removing one is an action that you take.

On zero data retention (ZDR): Claude Managed Agents is not eligible. A single exception exists, which is self-hosted Managed Agents under Legacy ZDR. Both parts of that exception matter, the self-hosted setup and the Legacy ZDR arrangement. An agent that runs in a `cloud` environment, meaning a cloud sandbox on Anthropic-managed infrastructure, falls outside the exception and is not ZDR-eligible. If you want old transcripts gone, build deletion into your own workflow.